**Projects in Claude: who can use them**

Projects are a Claude feature that holds a set of chats together with a knowledge base and instructions that apply to all of those chats. They are available to all users, and a free Claude account is enough to create one. Free accounts come with a cap, however: a free user can create a maximum of five projects. New projects are started from the Projects page at claude.ai/projects.